**Feature by feature: where a Claude API refusal shows up**

A refusal is a 200 response with `stop_reason: "refusal"`, accompanied by a `stop_details` object that describes it. The place to look and the next action depend on the Claude API feature in use. The table applies to models that support refusal responses, such as `claude-fable-5-2` or `claude-opus-5`.

| Feature | How the refusal appears | What to do |
| --- | --- | --- |
| Streaming | `stop_reason` and `stop_details` are in the `delta` of the `message_delta` event | Read that event to detect it |
| Structured outputs | The refusal overrides the schema, so output might not conform | Check `stop_reason`, then parse |
| Batches | `result.type` is `"succeeded"`, and the message has `stop_reason: "refusal"` plus the same `stop_details` | Inspect each message, not just the result type |
| Message threads | The response is refused as usual | Start another thread, which the SDK's thread helper does for you |
| Compaction | No summary is written; threshold compaction returns a `compaction` block with `null` `content` | Keep the original messages |

Fallback, which retries a declined request on another model, has gaps in two of these rows. It never runs for a summary that safeguards declined during compaction. Batch requests can't set `fallbacks` at all: a `server-side-fallback` beta makes batch creation fail with a 400 error that names the request, and without such a beta the request is returned as an errored result.

The thread rule has an exception as well, which applies when the declined call was a summary.